**Where a thread is deleted decides what happens to its files**

Files that Claude saved outside the user's folders can be lost along with a Cowork project thread. Deleting through the thread's menu in the project keeps Claude's files with the project, while any other place, such as **Recents**, removes those files together with the thread. A warning from the app comes ahead of that removal. The distinction matters in organizations that have the project coordinator on and run Claude Desktop with their own model provider.